Claude Sonnet 5.5 ran alone on Anthropic's internal agentic-coding benchmark on September 24, 2026, with one attempt per repository task. At `high`, its default effort, it cost $0.33 USD per attempt and scored 77.8%. Claude Opus 5.5 at its own default, `medium`, solved 86.6% of attempts for $0.84 USD each. Claude Sonnet 5.5 therefore finished about 9 points behind while costing about two fifths as much per attempt.